A developer-experience team at a retailer has two goals for Claude Code. They want their own list of add-ons that may push messages in, and they want the company's customizations to run last, after anything an engineer has installed.

The first goal is served by `allowedChannelPlugins`, which replaces the default allowlist of channel plugins, the plugins that can push messages. Their list takes the place of the default and is not added to it. This key is managed-only, so it goes in the settings the organization deploys.

The second goal calls for `appendPlugins`, which runs the organization's mods after every mod a user installs. Its scope is `User or managed`, meaning `~/.claude/settings.json` or managed settings. A project's `.claude/settings.json` is a valid place for neither key.